The mid-conversation system message, a `{"role": "system"}` entry appended to `messages` in the Claude Messages API, improves on two alternatives for an instruction discovered mid-session. Compared with editing the top-level `system` field, it leaves the beginning of the prompt unchanged, so the next request still reads the cached prefix. Compared with writing the instruction as ordinary user text, it is applied as a system instruction. It is appended at the point where the instruction becomes relevant. The feature is stable on supported models such as `claude-fable-5-2` and `claude-opus-5-6`.